A teenager in Ecuador is stuck on a homework assignment, and the explanations he finds online follow another country's syllabus. He has seen his mother use a chat assistant for shopping and asks whether it can do anything else. If that assistant is Zapia, built by the startup BrainLogic on Claude and Google Cloud, it can. Anthropic's case study says that beyond product discovery, purchases, customer support and local business search, Zapia can help with many other localized tasks. The examples it names are schoolwork using regional curricula, entertainment recommendations and news summaries. Zapia reaches Latin American users through familiar messaging apps such as WhatsApp.